**Filling a file-input element with Claude's browser tools**

Putting one or more files into a web page's file-input element through the Claude Messages API has two requirements. The element has to be targeted by reference with a `BrowserRefTarget`, so a viewport coordinate does not qualify. The files have to be listed in `paths`, in `document_ids`, or in both. Without a `tab_id`, the action applies to the active tab. A placeholder stands in for the document reference here:

```json
{
  "target": { "type": "ref", "ref": "ref_7" },
  "document_ids": ["..."]
}
```

The input type is `BrowserFileUploadInput`, used by the browser tool `file_upload`.